**Q: I've run ops reviews for years, so I'm curious what the StockPilot skill expects in the Monday report versus the monthly one.**

The StockPilot weekly-report skill, part of Anthropic's Code with Claude 2026 workshop materials, gives the two reports different subjects. The Weekly report, on Monday, is organized per warehouse and has three things to cover: the top concerns, open purchase orders (POs) aging past their lead time, and SKUs that have been below their reorder point for more than 5 business days. The Monthly report is the supplier review. It covers suppliers whose on-time rate slipped and SKUs whose primary supplier may need changing.